Austin Lau's checklist for Claude Cowork tasks spells out inputs, outputs and repetition. Multiple inputs means several files, a whole folder, or a file plus some connectors. With only one input, chat probably handles the job, though he advises experimenting anyway. The output is a deliverable such as a doc, a deck, a spreadsheet or a CSV. One-off tasks are fine, but Lau, who works at Anthropic, calls recurring tasks the sweet spot because they can be scheduled to run in Claude Cowork.